Ingrid consults for an architecture firm whose agents draw tools from outside servers. Her client asks which server each set of tools comes from and what settings apply to the set as a whole.

She can answer from the `anthropic_beta_agents` data source of the Anthropic Terraform provider, the public beta provider that manages Claude Managed Agents resources as code. Tools from an MCP server are described at `items.tools.mcp_toolset`, which has three read-only attributes. `mcp_server_name` is a String naming the server. `configs` is an attributes list whose entries carry a name, an enabled flag and a permission policy. `default_config` is the resolved default configuration for all tools from an MCP server.

```hcl
data "anthropic_beta_agents" "firm" {}
```

For the client's first question Ingrid reads `mcp_server_name`, and for the second she reads `default_config`.